**What goes in Client ID for the Salesforce MCP server**

When an admin adds the `salesforce` MCP server entry for Claude Desktop, its OAuth settings ask for a Client ID. An agent running on a user's local machine does without the consumer secret, so only one credential has to be copied from Salesforce. It comes from the agent registered for Claude Desktop in the Headless Toolkit App, where Salesforce calls it the **Consumer Key**.